**Code with Claude Tokyo: shape of the day**

Code with Claude Tokyo, an Anthropic event, had an agenda covering one day. It began with check-in and breakfast at 08:00 and closed with an evening reception at 18:00–20:00. Between those points, sessions were scheduled in parallel across three tracks: a main stage, a breakout stage and workshops. Many of the sessions were marked as presented in Japanese. The schedule also held a morning break at 10:00–10:30 and lunch at 12:30–14:00.